A parser for the Claude API's raw SSE (Server-Sent Events) stream needs to match each block's end to its beginning. A text block is announced while still empty:

```
{"type":"content_block_start","index":0,"content_block":{"type":"text","text":""}}
```

Once its content is complete, it is closed by:

```
{"type":"content_block_stop","index":0}
```

The closing event doesn't repeat the `content_block` object. What links the two is the number both carry, here 0, in the `index` field.